The Cost fields line in the Claude for Manufacturing plugin's sample `### ERP scope` section names which ERP field holds each cost meaning and attaches notes where a field should not be used. In the sample, standard cost is "not used (Standard Costing off)", and the purchase price field `cost` is flagged "not a cost basis" because it equals the sell price on all the plant's parts.

```markdown
- **Cost fields:** standard cost - not used (Standard Costing off) - average
  cost `averagecost` - last purchase `lastpurchaseprice` - purchase price
  `cost` (equals sell price on all 10 parts: not a cost basis)
```